Halfway down a page of algebra in a colleague's draft, a lecturer named Odile realizes she has no idea what the calculation is aiming at, though every line checks out. The math-olympiad skill in Anthropic's claude-plugins-official repository lists this fault in its presentation guide as "missing signposts": a page of computation with no markers such as "we are reduced to" or "it suffices to show". The guide counts it as a flaw because the reader shouldn't have to reverse-engineer the proof's strategy. Odile can ask her colleague to add those markers where the goal changes. The guide's LaTeX template suggests the wording, telling authors to end a reduction step with "We are reduced to showing that ...".